A company that's already eligible for Enterprise Frontier Safeguards (beta) can go straight to the Finish setup step; the sign is a button such as **Accept terms** or **Set up organizations** where the Verification Portal would otherwise display the application. If you do submit, confirm that it was sent. Being told right then that the organization isn't eligible yet means it wasn't, and Anthropic won't issue a decision. A submission that went through is labeled **In review**.